Servers are up again at a car rental company after a database restore, and sandboxes are still stopped. The administrator holds a list, made before the restore, of five fleet-pricing agents that were on hold. Some of them now show as unpaused.

A self-hosted Claude Managed Agents restore undoes pauses made after the backup, so he pauses each of the five noted agents again. He then repeats each forced stop and redoes other later changes, such as revoking keys.

Had he been unable to read the list beforehand, the steps would be broader. He would read `GET /v1/agents?include_archived=true` now and note agents whose `status.type` is `pausing` or `paused`. That list lacks pauses made after the backup, so he would pause every agent, archived ones included. Later he would unpause an agent he hadn't noted only if he was sure it wasn't paused before the restore.